"Will checking our spending add to our spending?" asks the founder of a language-flashcard app, who hesitates to run an hourly job that pulls the company's Claude consumption into a dashboard. The worry about tokens is unfounded. The Usage and Cost Analytics API returns an organization's real usage and cost numbers, and its calls are report reads rather than model calls, so they consume no tokens. It has two endpoints: `GET /v1/organizations/analytics/usage` for token counts and `GET /v1/organizations/analytics/cost` for money.

Access is the real question. The credential that the API needs depends on the organization type and the platform, so the founder should find out which one applies to the company's setup. Individual accounts have no such credential. If the app ran on an individual account, the fallback would be to estimate the token profile from the request-building code.